**Giving an MCP tunnel stack a forward proxy address**

Your network sends outbound traffic through a forward proxy, and the Claude Enterprise MCP tunnel stack has to use it. Ideally, have a rule that lets the stack pass without credentials if the forward proxy requires them. Write the address with an `http://` prefix, as in `http://proxy.example.corp:3128`. Nothing but connections to Anthropic goes through it, so skip `NO_PROXY`, and don't define `HTTP_PROXY`. Both the tunnel client and the setup component take the address from `HTTPS_PROXY`.